No model on the Microsoft Foundry (hosted on Azure) list for on-demand compaction is exclusive to it. All seven also appear among the 17 models shared by Microsoft Foundry (hosted on Anthropic), Claude Models on Google Cloud (Anthropic managed) and Claude Models on Google Cloud (Google managed). The Azure-hosted list is therefore a subset of that shared list. On-demand compaction is a Messages API beta in which the application chooses when Claude summarizes a conversation.